Files left behind by deleted sessions, or by sessions lost during a restore, may not survive an upgrade of self-hosted Claude Managed Agents. The risk applies to Kubernetes deployments whose current release is 0.16.0 or older, and the deletion is permanent. Those files sit on the sessions' `/workspace` volumes. Save whatever you need before the old release stops, using the Kubernetes tooling you already have.